Sam already uses a Claude Code plugin catalog from the GitHub repository `acme/x-tools`, which is registered under the name `toolbox`. A coworker shares a different catalog whose name is `acme-x-tools`. Nothing on Sam's list has that name, yet `claude plugin marketplace add` downloads it and then reports:

```text
Can't use the marketplace name "acme-x-tools"
```

The clash is with a download folder. Claude Code downloads a plugin marketplace added from a `github` source through a folder named `<owner>-<repo>`, here `acme-x-tools`, whatever that marketplace's own `name` is. In Claude Code v2.1.290 or later, while that marketplace is registered under a name other than `acme-x-tools`, the command refuses a different marketplace named `acme-x-tools`.

Sam asks the coworker to pick another `name` in their `marketplace.json` file.